**Where each field goes in UserPromptSubmit output**

*I put `decision`, `reason` and `sessionTitle` all inside `hookSpecificOutput`. Is that the correct layout for a Claude Code `UserPromptSubmit` hook?*

Move two of them out. In this hook's JSON output, `decision` and `reason` belong at the top level of the object. The other event fields, `additionalContext`, `sessionTitle`, and `suppressOriginalPrompt`, go inside `hookSpecificOutput`, next to `hookEventName` set to `"UserPromptSubmit"`. This example blocks the prompt and shows all the fields in position:

```json
{
  "decision": "block",
  "reason": "Explanation for decision",
  "hookSpecificOutput": {
    "hookEventName": "UserPromptSubmit",
    "additionalContext": "My additional context here",
    "sessionTitle": "My session title",
    "suppressOriginalPrompt": true
  }
}
```

Leave `decision` out when the prompt should proceed.